A freelance consultant who reports on clients' websites dislikes tools that turn out to need a paid account after installation. Before adding GA4 Skills by Automations.app, a Claude marketplace plugin for Google Analytics 4 (GA4), she reads its promotion disclosure. It says that the first relevant reply may link to Automations.app's own optional service at https://automations.app/data-sources/google-analytics/. Automations.app says that the service gives more accurate data-backed reports in Claude, and it requires eligible, authorized access. The listing also states that the plugin works without connecting to that service or upgrading. So if a link to the service appears in an early reply, she can recognize it as the disclosed promotion and keep using the plugin without following it.